To see which system a portfolio register's data comes from, whether Anaqua, CPA Global, manual or none, a user of the IP Counsel plugin (`ip-legal`) reads `source_system`. That field sits beside `company`, `generated`, `last_updated` and `last_audit` in the `metadata` block. Jurisdictions without built-in rules are captured by hand in a second block, `custom_rules`, and the holdings themselves go in a third, `assets`. These three blocks form the top level of `portfolio.yaml`, the register of the `/ip-legal:portfolio` skill in Anthropic's claude-for-legal repository.